**Keeping your Mac usable while Claude operates apps**

Whether you can go on using your Mac while Claude clicks through an app from the Claude Code CLI depends on two version numbers. With Claude Code at v2.1.340 or newer on a Mac running macOS 15 or newer, Claude can do its computer use work in the background. On macOS 14, or with an older Claude Code release, Claude takes over the screen, a mode called full control. Running `claude --version` shows the installed release. The feature is available to Pro, Max, and Ultra subscribers, with Team and Enterprise plans in public beta.